"(local mode)" is the label that Anthropic's HIPAA configuration for Claude organizations attaches to Claude Code and Cowork to mean a local session, as distinct from a cloud session. A local session runs in one of three places: Claude Code in the terminal, Claude Code in the Code tab of Claude Desktop, or Cowork in Claude Desktop. The Claude Code extensions for VS Code and JetBrains fall outside the term.